`<plugin>/agents/<name>.md` is the file a contributor adds to create a new agent in Anthropic's Claude for Legal repository. It holds two things: scheduling frontmatter and the agent's system prompt. A second piece is optional, a matching cookbook directory that is added only if headless deployment is wanted:

```
<plugin>/agents/<name>.md
managed-agent-cookbooks/<name>/
```

The `<name>` placeholder is the same in both paths.